An organization that has used Claude for months might expect a newly added encryption key to reach its older stored data too. It doesn't: the dividing line is the moment the key takes effect, and only data written past that point is protected by the key. Earlier data falls outside it. This limit is one of the commitments of customer-managed encryption keys (CMEK), where the customer holds the key in its own cloud and Anthropic uses it for certain data at rest.